**Q: My job could take a couple of hours, makes lots of tool calls, and needs its files to still be there when the user follows up. Good fit for Claude Managed Agents?**

Yes, that matches two workloads that Claude Managed Agents (beta) is best for. One is long-running execution: tasks lasting minutes or hours that involve multiple tool calls. The other is stateful sessions. A session is a running agent instance within an environment, and it offers a persistent filesystem and conversation history across multiple interactions.

For your case, the multi-hour run falls within the intended use, and the user's follow-up in that session can build on both the files and the earlier conversation.